**Design note: ICD-10 reference data for an EHR integration team using Claude Code**

*Context.* Our team maintains code validation logic in an electronic health record (EHR) system. Healthcare IT and EHR integration teams are among the intended users of Claude's ICD-10 connector. The others are medical coders and health information management professionals, revenue cycle and billing teams, Clinical Documentation Improvement (CDI) specialists, medical auditors and compliance officers, and healthcare data analysts and population health teams.

*Code sets in scope.* The connector covers two HIPAA-mandated US standards, both effective since October 1, 2015. Diagnoses use ICD-10-CM (Clinical Modification), which the CDC's National Center for Health Statistics (NCHS) developed under WHO authorization. Inpatient procedures use ICD-10-PCS (Procedure Coding System), which CMS developed. Both are updated annually, so our own coding databases need to follow the yearly revisions.

*Where the data comes from.* On the provider side, the connector accesses a locally stored database of the 2026 ICD-10-CM and ICD-10-PCS code sets published by CMS and CDC/NCHS. Three kinds of information are included:

- code structure, meaning chapter, category and subcategory
- short and long descriptions
- HIPAA transaction validity flags

*Developer setup.* Each developer runs two commands in Claude Code, in this order. The first adds the `anthropics/healthcare` marketplace and the second installs the plugin:

```
/plugin marketplace add anthropics/healthcare
/plugin install healthcare@healthcare
```

A restart of Claude Code follows. The last step is to run `/mcp` and verify that the server named ICD10 Codes is connected.